**Q: Our HTTP forward proxy is now in place for a Claude Enterprise MCP tunnel. Is a single tool call enough to verify the setup, or is there a step before it?**

A: A log search comes first, and the tool call is the second of two stages. Search the tunnel client's log for two strings, `relay authenticated` and `at capacity`. A passing result has `relay authenticated` lines that list your route names, which shows that Anthropic accepted the connect token, and no `at capacity` line. On Docker Compose, run this in the deployment directory:

```bash
docker compose logs tunnel-client | grep -E "relay authenticated|at capacity"
```

Helm installs run the same `grep` over `kubectl logs` output and also expect `2/2` under `READY` for each pod. If the output differs, troubleshoot the connection. After that, test the tunnel with a tool call.